A finance analyst preparing a budget needs to find which vendor contracts mention a particular fee, and she also has a few files of her own to bring in. She asks a colleague whether Claude has a plugin with tools for finding and reading contract documents.

Her colleague points to LinkSquares on the Claude marketplace, whose listing says users can search their contract repository from Claude. Three of its tools concern search and documents: `search_documents_public`, `search_results_public`, and `get_full_document_text`. Two more are named for file uploads: `list_uploaded_files` and `render_file_upload_widget`. These five are part of the plugin's 14 tools. LinkSquares is described in its listing as purpose-built for legal and business teams, which includes a finance role like hers.